Route B of the Binder Gauntlet guide, in Anthropic's anthropics/life-sciences repository, runs Claude Code with the GPU steps of a miniprotein binder design run submitted as batch jobs on the user's cluster. The guide says to complete Route A, the route on a GPU machine the user controls, once before trying it. Claude Code must run where `kubectl` runs with a context for the cluster, or where `sbatch` runs on a login node. The image or environment described in `cluster/README.md` has to be in place.